Wonda, the Claude-powered coaching layer used in Wondr Health's weight management program, shortened participant onboarding to a 10-minute guided conversation, according to Anthropic's case study on the company. The same stage historically took a human coach 30 to 60 minutes. The case study says the reduction came without shortening the coaching relationship that onboarding leads into.